For tidiness, the architect of a crossword-construction tool proposes three registrations in the Claude Console: the existing one for website login with Claude, the existing one for Linked billing, and a fresh one for people who join through the connector.

The third one causes trouble. Under signing in with Claude (beta), every OAuth app gives a person a different identifier, the `sub` value. A puzzle maker who logs in on the website through one app and arrives from the connector through another presents two `sub` values, and the tool can end up creating two accounts for her. The product and its connector should therefore use one OAuth app. Because the crossword tool already supports signing in with Claude, the right one is that existing sign-in app. Having a separate app for Linked billing doesn't change the choice.